**`effective_organization_settings` response object**

`effective_organization_settings` is the `type` value of the JSON object that Anthropic's Compliance API returns with status 200 from `GET /v1/compliance/organizations/{organization_id}/settings`. The object has four top-level fields: `api_keys`, `organization_id`, `settings` and `type`.

```json
{
  "api_keys": [
    {
      "id": "id",
      "created_at": "2019-12-27T18:11:19.117Z",
      "created_by_id": "created_by_id",
      "is_active": true,
      "name": "name",
      "scopes": [
        "string"
      ],
      "expires_at": "2019-12-27T18:11:19.117Z",
      "type": "compliance_api_key"
    }
  ],
  "organization_id": "organization_id",
  "settings": [
    {
      "name": "access_transparency_enabled",
      "value": true,
      "type": "boolean"
    }
  ],
  "type": "effective_organization_settings"
}
```

`api_keys` and `settings` are both arrays of objects.